**Q: I'm on the free version of Claude. Do I have to paste my project details again every time I ask a follow-up, or is remembering things only for paying users?**

Within a single chat, you don't need to repeat yourself. Claude remembers context from earlier in the same conversation, and that holds for all users, including those on the Free plan. Point back to what you already shared with a phrase like "As mentioned earlier" and build from there. What's limited to paid plans (Pro, Max, Ultra, Team and Enterprise) is carrying context across separate conversations, through searching past chats or using Claude's memory and project summaries.